# Line-by-line commentary on a regional revenue script

The Python below is typical of what Claude writes when programmatic tool calling on the Claude API is applied to a batch job. The feature runs Claude's code in a code execution container, where it can call tools that the developer defined. It needs code execution tool version `code_execution_20260120` or later and a supported model, for instance `claude-opus-5-6`.

```python
regions = ["West", "East", "Central", "North", "South"]
results = {}
for region in regions:
    rows = json.loads(await query_database({"sql": f"<sql for {region}>"}))
    results[region] = sum(row["revenue"] for row in rows)

# Process results programmatically
top_region = max(results.items(), key=lambda item: item[1])
print(f"Top region: {top_region[0]} with ${top_region[1]:,} in revenue")
```

**The list and the `for` statement.** Five regions need five calls to the same tool. Putting them in one loop replaces a model round trip per region with a single one. In general the pattern takes N round trips to 1.

**`await query_database({...})`.** `query_database` is the developer's tool, exposed as an awaited function. Its argument is a dict with the tool's input, here a `sql` key.

**`json.loads(...)`.** The tool's result arrives as a JSON string, and this call converts it to rows.

**`results[region] = sum(...)`.** Each region's rows shrink to one total stored in a dict.

**`max(..., key=lambda item: item[1])`.** The comparison uses the totals and yields a pair of region name and revenue.

**`print(...)`.** Only the winning region and its revenue are printed.

Once the script has completed, the final API response has `stop_reason: "end_turn"` rather than the `"tool_use"` seen during pauses. Its content is a `code_execution_tool_result` block, then a `text` block with Claude's answer.